Workload Identity Federation covers two settings for code that calls the Claude API: CI (continuous integration) and servers that have an identity provider. Claude API authentication methods are matched to the location of the code, and this one is meant for those automated environments. It is not limited to SDK use. A program that sends direct HTTP requests can also get an access token through Workload Identity Federation and present it like this:

```
Authorization: Bearer <token>
```